**We have a lot of uploads by now, and I want a Ruby script that goes through every one stored with Anthropic. What should I reach for?**

Use `client.files.list` together with `auto_paging_each`. In the Anthropic Ruby SDK, `list` is the Files API method that lists your files, and it supports `auto_paging_each`, which iterates over the listed files across pages. Your script can therefore walk the whole listing without a hand-written paging loop. If it also needs to inspect or remove files, `client.files` provides `retrieve_metadata` and `delete`. Before running it, confirm that the SDK is version 1.64.0 or later: that's what `client.files` requires now that the Files API is out of beta and called with no beta header.